Ahead of a planning meeting, a marketing strategist is asked how users feel about rival products and which rivals are better liked than others. She has only scattered impressions and wants a way to see the opinions side by side.

Sourcegraph, a code intelligence company, built something for that purpose. Anthropic's Claude Enterprise case study reports that Sourcegraph used Claude to create a competitor sentiment dashboard. Sentiment here means how users feel about a product, and the dashboard tracks and compares it across competitors. The study lists simpler competitor sentiment analysis among the things Sourcegraph achieved with Claude. It presents the dashboard as one of two key workflows into which Sourcegraph incorporated Claude, alongside weekly community feedback reports for the product team.